`claude_code_key_creator_not_member` and `organization_on_hold` are error codes that the Claude Models API's Get a Model endpoint (`GET /v1/models/{model_id}`) can return. Both come with HTTP status 400. The code appears in the response body as the value of `error.details.error_code`. These two are in addition to the general HTTP errors, which any method of the API can also return.